A logistics team summarizes shipment delays with Claude through Amazon Bedrock's InvokeModel API. They added an HTTP header to turn on an experimental feature, yet the feature never activates.

On Amazon Bedrock, the place for beta names (the identifiers of experimental Claude features) depends on which API is called. InvokeModel looks for them in the request body and does not read them from a header. The team should list them in the body's `anthropic_beta` array, with each name as its own element:

```json
"anthropic_beta": ["feature1", "feature2"]
```

Claude in Amazon Bedrock, which uses `bedrock-mantle` endpoints, works the other way. It takes the names in the `anthropic-beta` header. The body field is spelled with an underscore and the header with a hyphen.